An operations developer at a consulting firm already syncs roles and groups from Claude into an internal reporting tool using a Compliance Access Key. Now the report needs a tab listing the firm's Claude add-ons, and he expects to request another credential.

He may already have what he needs. The `read:compliance_org_data` scope is the Compliance API's scope for organization metadata (names, types, roles and groups) and effective settings. While the Compliance API is on, it also grants every `GET` endpoint of the Plugins API, which is available to Claude Enterprise organizations. A Compliance Access Key with that scope can therefore call `GET /v1/organizations/plugins` and read plugins with no second key.

The grant stops at reads. It covers no write, such as uploading or deleting a plugin, and it leaves out marketplace validation, the check of marketplace content before connecting it.